A director running a research program with many collaborators needs to share credits among them, bring people on or take them off, watch team usage and keep everyone within Anthropic's policies. All of this becomes possible when the credits sit under a single organization ID. To get there, Anthropic advises creating one account for the whole program and applying from it; upon approval, that is how credits are allocated under the AI for Science Program.